**Code review question: a four-thread fixed pool is passed to both `completionExecutor` and `streamHandlerExecutor`. Approve?**

Request a change. In the Anthropic Java SDK, `streamHandlerExecutor` runs the handlers for async streams, while the completion executor starts async requests, processes their responses and runs chained callbacks. Each async stream keeps its `streamHandlerExecutor` thread until the stream ends. With one four-thread pool doing both jobs, four open streams could take every thread and delay all other async calls. The same risk applies to any bounded executor, since a few streams can fill it, so don't pass the same bounded executor to both methods. The `completionExecutor` method is available in the latest version of the SDK.